Every number on the floor map in a Claude for Manufacturing daily report is one that the report has already calculated. OEE (overall equipment effectiveness), availability, performance, quality, downtime minutes and an open outage's start time, if there is one, are read from the figures block for each `confirmed` machine, and no fresh calculation is made. Code builds the picture as inline SVG with those values baked in, using `canvas_aspect` for the proportions of the canvas. The feature is the floor schematic of the `daily-production-report` skill.